**Session tab or Threads tab: which one for investigating an expensive run?**

Both, for different angles. They are tabs in the Inspector, the side panel of the Claude Console session viewer for Claude Managed Agents (beta), open to Developers and Admins.

The Session tab covers the whole session. Alongside details and metadata, it shows cumulative cost over time, which helps you see when spending rose. If the session has a budget, the tab also shows spend against it.

The Threads tab breaks things down. Every thread is listed with its status, context size, and cost. Select a thread for more, such as its agent, model, context usage, and cost. Use this tab to find which thread accounts for the most spending.